`cargo add anthropic --features foundry` adds Anthropic's Rust SDK with the feature for Claude in Microsoft Foundry turned on. The setup pairs it with `tokio`, built with the `macros` and `rt-multi-thread` features. A third command applies only to Microsoft Entra ID authentication and brings in the Azure Identity library along with `anyhow`:

```bash
cargo add anthropic --features foundry
cargo add tokio --features macros,rt-multi-thread

# For Entra ID authentication, also install the Azure Identity library and anyhow
cargo add anyhow azure_core azure_identity
```